Requests to a shipping-container packing tool come in two kinds: quick unit conversions and awkward puzzles about fitting mixed pallets. Its developer wants Claude Opus 5.6 to spend effort only on the puzzles, and the company buys its AI services through Microsoft Foundry.

Adaptive thinking fits, because Claude determines for each request whether to think and for how long, with no token budget to set. The hosting option matters here. Claude Opus 5.6 is listed for adaptive thinking through the Messages API on Microsoft Foundry (hosted on Anthropic). On Microsoft Foundry (hosted on Azure), the only Opus models listed are Claude Opus 5.5, Claude Opus 5, and Claude Opus 4.8.

The developer should therefore look at the Anthropic-hosted option. This request field selects the mode:

```json
{"thinking": {"type": "adaptive"}}
```